**Two endpoints, two kinds of evidence**

The Claude Plugins API stores files through two requests: Create a plugin makes a new plugin in a marketplace, and Create a version adds a version to an existing plugin. Neither accepts an `Idempotency-Key`, so a repeated upload can store the same files twice. The first attempt's outcome is in doubt after a `5xx` response, after a response that never reached you, and after an error that might follow a retry of your own. All three call for a check, and the endpoint determines which one.

Create a plugin has a natural test in the plugin's name. A marketplace normally holds a single plugin under any one name, so sending the create a second time shows whether the name is now occupied. If the second request succeeds, the first attempt almost certainly left nothing behind, and you carry on with the new response. A `409 plugin_name_taken` response instead requires a closer look at who holds the name.

Create a version is checked by reading before writing. Record the plugin's `latest_version_id` before you upload. After the failure, list the plugin's versions and examine the ones newer than the recorded ID. A caller who recorded nothing falls back on time and examines the versions created since the first attempt.

The version check leaves a small gap. When no newer version is yours, the next step is to send the upload again. If the first attempt is stored after all, the plugin then has two identical versions, and a single version cannot be deleted.

The reads in these checks mean that the API key needs a read scope in addition to `write:plugins`.